**Q: How fast can someone at Spotify get from an idea to something colleagues can try?**

Within an hour or two, according to Niklas Gustavsson, Spotify's Chief Architect and VP of Engineering. He told Boris Cherny in Spotify's Office Hours interview that in that time a person can have a working prototype to share, showing what the idea looks like "in real life, with real users, real data, and so on." Expressing such an idea used to mean motivating a group of engineers to build it. He said the change also helped engineers who were not very familiar with building in Spotify's mobile apps. In his words, "those types of things were unimaginable a year ago, and now we're doing them every day."